**Q: What's the `setup` container for in the Claude Enterprise MCP tunnel stack? It sounds like a one-time installer.**

It has work to do after installation too. The `setup` component handles certificates for `mcp-proxy`, the proxy that receives Claude's encrypted requests and sends them to your private Model Context Protocol (MCP) servers. It creates the proxy's server certificate along with the certificate authority (CA) that signs it. Using a setup token, it then adds that CA to the tunnel, which is what lets Anthropic verify the proxy's certificate.

Scheduled runs of `setup` renew the certificate. The component relies on the tunnel certificate API, which is in beta, unless you use your own certificates.